`userPluginUploadsEnabled` and `skillCreationEnabled` affect what automatic import copies when Claude Desktop 5.11492.0 or later moves to the Enterprise Admin Console. Plugins that users uploaded are migrated unless `userPluginUploadsEnabled` is `false`, and skills that users saved are migrated unless `skillCreationEnabled` is `false`. Optional organization plugins that users turned on migrate if the organization offers them from its plugins directory, from a marketplace that its inference gateway serves, or from a marketplace at the same repository or URL as before. Changing those settings later doesn't migrate skipped items.